A graduate student has just moved a binder design project onto a new server and wants to confirm the sequence-checking tool works there before trusting its numbers. The binder-gauntlet skill from Anthropic's anthropics/life-sciences repository gives Claude a step for first use in a new environment, a self-test of its bundled profiling script:

```
python3 "${CLAUDE_SKILL_DIR}/scripts/sequence_profile.py" --self-test
```

The run should end with "self-test passed". After that, the skill tells Claude to run `sequence_profile.py` on the shortlist every round instead of re-deriving the motif rules. The script turns designed sequences into a table with one row per design, including liability motifs with their positions, pI and net charge, and candidate protease sites, so the student gets that table for each round's shortlist.